Jun runs a recipe assistant on Claude Haiku 5.5 from an API account created before August 31, 2026. His code reshuffles the system prompt and old messages on each turn, and it gets no errors. He would like lower bills and quicker replies.

Preserved thinking, the Messages API check that a thinking block returns with its original context, doesn't apply to his account on Claude Haiku 5.5. Following its pattern still helps him. A thinking block is an encrypted record of Claude's reasoning, sent back with each exchange. Keeping thinking blocks consistent lets the API reuse cached prompts more often, which reduces costs and response time.

Jun should resend the blocks with the same system prompt, tools, and earlier messages that produced them. That also prepares the assistant for Claude Fable 5.2 and Claude Mythos 5.2, where preserved thinking applies to all API accounts.